Porting a chess-commentary bot from Python to TypeScript, its maintainer expects to relearn every exception name. The status classes carry over, because both Claude SDKs use the same names. Python keeps them in the `anthropic` package, and TypeScript exposes them as properties of `Anthropic`.

| Status | Class |
| --- | --- |
| 400 | `BadRequestError` |
| 401 | `AuthenticationError` |
| 403 | `PermissionDeniedError` |
| 404 | `NotFoundError` |
| 409 | `ConflictError` |
| 413 | `ContentTooLargeError` |
| 422 | `UnprocessableEntityError` |
| 429 | `RateLimitError` |
| 504 | `GatewayTimeoutError` |
| 529 | `OverloadedError` |

So `anthropic.NotFoundError` in the old code becomes `Anthropic.NotFoundError` in the new. For server-side failures as a group, `InternalServerError` catches every 5xx, such as 500, 504, and 529. A handler for `OverloadedError` or `GatewayTimeoutError` belongs ahead of it, since the narrower class goes first.